**FAQ: which Claude models draw on the same rate limit?**

These answers concern Claude Platform's Rate Limits API, part of the Admin API. It reports limits per *rate limit group*, and a group of type `model_group` is a set of model versions that count against one shared set of limits.

*No group is labeled Claude Opus 5.6. Does the model lack a limit?*
The label is the wrong field to check. `display_name` may mention only some of what an entry covers. In Anthropic's sample response, the group labeled "Claude Opus 5.5" has `"models": ["claude-opus-5-5", "claude-opus-5-6"]`, so Claude Opus 5.6 shares its limits with Claude Opus 5.5. Membership is read from `models`.

*Do Claude Opus 4.6 and Claude Opus 4.8 have separate allowances?*
In that sample they do not. The entry labeled "Claude Opus 4.x" holds five strings: `claude-opus-4-5`, `claude-opus-4-5-20251101`, `claude-opus-4-6`, `claude-opus-4-7` and `claude-opus-4-8`. One `requests_per_minute` value, one `input_tokens_per_minute` value and one `output_tokens_per_minute` value apply to all five together.

*Can the API find the group for me?*
Yes. Send a model ID or an alias as the `model` query parameter to `/v1/organizations/rate_limits`, and only the entry containing it comes back. With the Python SDK:

```python
client = anthropic.Anthropic()

rate_limits = client.organization.rate_limits.list(model="claude-opus-5-6")
```

*Does that filter work for a single workspace?*
No. The workspace endpoint, `/v1/organizations/workspaces/{workspace_id}/rate_limits`, doesn't accept `model`. The parameter belongs to the organization endpoint alone.

*What happens with a string that belongs to no group?*
The organization endpoint answers with a 404 error. Every model the organization has access to matches its group, so an accessible model passed by a correct ID or alias finds its entry.